`BatchCreateParams`, the class that describes a new Message Batch (a group of asynchronous Messages API requests), exists under one name in two packages of the Claude Java SDK. The import therefore has to match the client path in use. The beta package pairs with `client.beta().messages().batches()`, and the non-beta package pairs with `client.messages().batches()`.

For `client.beta().messages().batches()`:

```java
import com.anthropic.models.beta.messages.batches.BatchCreateParams;
```

For `client.messages().batches()`:

```java
import com.anthropic.models.messages.batches.BatchCreateParams;
```